A prompt that says only "summarize this agreement" leaves a choice open, since many different summaries of the same legal text could be valid. One might center on the parties and another on notice requirements. Claude can find it hard to settle on what to keep under those conditions. The remedy is to give clear direction by naming, in advance, the specific details that the legal summary is meant to cover.